A security engineer has deployed a locked-down server list for Claude Code on Windows desktops and wants to see for himself that developers can no longer add their own. He starts spinning up a throwaway test server just to have something to try adding.

He can skip that work. With `managed-mcp.json`, the file that grants administrators exclusive control over MCP servers, in effect, this command on a managed machine is the check:

```
claude mcp add --transport http test https://example.com/mcp
```

It should fail with:

```
Cannot add MCP server: enterprise MCP configuration is active and has exclusive control over MCP servers
```

The URL doesn't have to point at a real server, because the policy check rejects the command before anything is contacted. This is one of two validation checks; the other is running `claude mcp list` and confirming that only managed servers appear.